`/apollo:prospect`, part of the Apollo plugin for Claude Code and Cowork, pulls three person filters out of the ideal customer profile (ICP) that the user writes. Job titles are placed in `person_titles`, seniority levels in `person_seniorities`, and the locations of the people themselves in `person_locations`. The skill extracts them in its first step, parsing the ICP, alongside a separate set of company filters.